**Q: My company doesn't let me hook work tools up to much of anything. I assume that makes Unpaid Intern useless for me unless my email and calendar are connected?**

That assumption doesn't match what the plugin's Claude marketplace listing says. The listing states that Unpaid Intern works with as much or as little as your company allows, across a range that runs from fully connected down to chat only. It also describes the live reads of mail, chat, calendar and tracker as optional, and it says setup is guided. If you want to add a work tool later, the /connect command connects another one or picks up where setup left off.